**Four safeguards for an agent that runs unwatched**

A scheduled agent can run late, repeat itself, mistake a read failure for a lack of news, or record work it never delivered. One safeguard answers each problem: a per-source bookmark that preserves items across late or skipped runs, a ledger of what was already reported, explicit reporting of unreadable sources, and confirmation of the post before any record is written. The README of the Daily brief quickstart in `anthropics/claude-quickstarts` says that this kind of failure handling makes up most of its design.